`transformations` is an optional field on an image content block in a Claude Messages API request. Setting its `oversized_image` key to `"error"` opts that image out of automatic resizing: if it is too large for a model named on the request, the API answers with a 400 `invalid_request_error` that gives the image's dimensions and the largest size that fits. The setting applies per image, and omitting it means `"downsize"`.

```json
{
  "type": "image",
  "source": { "type": "base64", "media_type": "image/png", "data": "..." },
  "transformations": { "oversized_image": "error" }
}
```